The simple streaming loop, a short synchronous Python pattern that answers custom tool calls in Claude Managed Agents, iterates once over a session's event stream:

```python
with client.beta.sessions.events.stream(session.id) as stream:
    for event in stream:
        ...
```

Its gaps are known. Dropped streams and restarts go unhandled. A tool error or a failed send stops it. When an interrupt closes a call before the tool has started, the loop still runs that tool. Every one of these cases is handled by the reference custom tool loop, the async Python pattern for clients that real users depend on.